**I uploaded the Claude for Outlook manifest this morning and hit Finish deployment, but half my team says nothing has shown up. Did I break something?**

Probably not, because a few hours is well inside the normal window. After an administrator deploys Claude for Outlook from the manifest file, the add-in can take up to 72 hours to appear for everyone.

People may also need to restart Outlook before they see it, so ask those colleagues to close and reopen the app, then open or select an email and look for the Claude button. While you wait, confirm that the missing people are inside the deployment scope you chose, and that you completed the Microsoft Graph admin consent step that follows Finish deployment.